**Uncaught errors in MCP programmatic tool calling**

In Model Context Protocol (MCP) programmatic tool calling (code mode), a model writes a script that runs in a sandbox and calls MCP tools. An uncaught error can terminate that script before it finishes. The host should then surface the error as the script's result, which lets the model self-correct. Tool calls made before the failure may already have taken effect, and the model is responsible for reporting any partial side effects already committed.